Recent integrated-terminal commands, their output, and the files open in editor tabs are all things a VS Code user can now ask Claude about. Availability has limits: Anthropic names third-party providers and disabled telemetry among the setups where it does not work. The capability belongs to Claude's extension for VS Code and appeared in the Claude changelog entry "Ask about your VS Code terminal," dated Dec 13, 2026.